Grace administers a warehouse inventory system. A colleague's weekend prototype lets an AI model adjust stock counts, and she has been asked to approve it. It trusts whatever arguments arrive, lets any caller run anything as often as they like, and returns raw database text.

The prototype is a Model Context Protocol (MCP) server that exposes tools, which are functions a language model can invoke. The MCP specification, version 2026-07-28, sets four security requirements for such servers. Servers MUST:

* validate all tool inputs
* implement proper access controls
* rate limit tool invocations
* sanitize tool outputs

All four carry MUST, so none of them is optional. Grace returns the prototype with one task for each: check every argument, control who may call each tool, cap how often tools can be invoked, and clean results before they leave the server.